Dong-hyun asked Claude Code to explain how failures spread across his team's services, and got back six dense paragraphs and a wide text table that wraps badly in his terminal. The information is right, but reading it line by line hides the pattern.

This is the case for a Claude Code artifact, an interactive page published from the session to a private URL on claude.ai (Pro, Max, Ultra, Team, and Enterprise plans; further requirements apply). The rule of thumb is to use one when terminal text is the wrong medium, that is, when the output is easier to look at and interact with than to read in sequence. Claude can build the page from anything the session can reach, including the codebase and data it pulls through connected tools. Dong-hyun simply describes the visual output he wants, and the page shows what took paragraphs to describe.